# Questions admins ask about day-to-day changes in Claude for Microsoft 365

These answers cover the Claude add-in for Excel, PowerPoint, Word, and Outlook when members sign in to an organization managed in the Enterprise Admin Console.

**I saved a setting. When will members have it?**
Expect about 10 minutes in the usual case, for an add-in that is online. A member whose add-in hasn't picked up the change should restart the Office app.

**Do members have to log out after I edit the connection?**
As a rule, yes: ask them to select "Logout" and sign in again. Tell them the cost in advance, because logging out deletes their saved Outlook conversations and writing style.

**Is there an exception?**
A new gateway address or a new gateway header applies with no logout, provided that the member's token still works.

**I added an MCP server with no tool rules. What stops a tool from running?**
Only the member's approval. The add-in prompts before each tool call, and it has no other check on the tool.

**Can members skip those prompts?**
Yes. Each server has an "Always allow" button named after it, such as "Always allow FactSet tools". Once a member selects it, the add-in stops asking, and the choice extends to all of that server's tools.

**Could I add a tool rule to tighten this?**
The add-in can't apply tool rules. Any rule, whatever its value, removes the entire server from the add-in.